Two builds are on Amara's list this week: her team's Zoom Meeting SDK application has to compile as a 64-bit program and as a 32-bit one. The vcpkg package manager is already on her machine, and she needs to know which outside libraries to fetch for each build.

The Zoom plugin's Meeting SDK Windows reference, part of a partner-built Claude plugin in Anthropic's knowledge-work-plugins repository, lists two required libraries, jsoncpp and curl. Each is installed with a triplet, the suffix after the colon that names the architecture and platform:

```powershell
# For x64
.\vcpkg install jsoncpp:x64-windows
.\vcpkg install curl:x64-windows

# For x86
.\vcpkg install jsoncpp:x86-windows
.\vcpkg install curl:x86-windows
```

Amara runs all four lines since she ships both architectures. Setting a default triplet is an optional step in the reference:

```powershell
$env:VCPKG_DEFAULT_TRIPLET = "x64-windows"
```